Omar has just finished building an incident-response bundle in Claude Tag and is still on its page. He faces a long list of Slack channels starting with `inc-` and doesn't want to pick them one at a time.

As an Owner of the Claude organization, he can create a channel rule right there. A channel rule attaches the bundle to every channel whose name matches a pattern. Under **Where it applies**, Omar selects **Add place** and types `inc-*` under **Where**. He selects the **Create channel group** option for that pattern, chooses the workspace under **Applies to** because his company has more than one, and selects **Add**.

The rule saves at once and covers that one workspace only. For a rule spanning all workspaces, he would use **Add**, then **Add a channel rule…** on the **Channels** tab, where **Applies to** offers all workspaces.